On a night shift at a charging company's support desk, a new agent gets a ticket: a driver plugged in, the session recorded zero kilowatt-hours, and the charger now shows an error. She wants an ordered procedure to follow rather than guessing. Her company runs its network on Monta and uses the Monta plugin for Claude. The plugin's `monta-charging-operations` skill provides step-by-step workflows for EV charging operators who use Monta. Its description names both halves of her ticket as cases it is meant for: investigating a failed, stuck or zero-kWh charge, and checking why a charger is offline or in error. A zero-kWh charge is one that delivered no energy. The skill comes with the plugin, which needs Monta API credentials from Monta Hub and is set up with `/monta:setup`.